A developer who has scheduled work in Claude Managed Agents may want to look back at earlier runs, or to put that work on hold. Both needs are covered by the feature called scheduled deployments. To review past runs, the developer turns to the scheduled deployment's run history. To put the work on hold, the developer pauses the scheduled deployment.